The 1.25x write price of the 5-minute prompt cache is what a Claude API caller pays, relative to the input price, for tokens that a change has invalidated. Those tokens would otherwise have been read at a small fraction of the input price, and the fraction varies by model. At list prices:

| Model | Cache read (x input price) | Write versus read |
| --- | --- | --- |
| Claude Haiku 5.5 | 0.1x | 12.5 times |
| Claude Opus 5.5, Claude Sonnet 5.5 | 0.05x | 25 times |
| Claude Fable 5.1 and 5.2, Claude Mythos 5.1 and 5.2 | 0.025x | 50 times |